The trade-study-report skill in Claude for Manufacturing specifies a header that counts a trade study's scores by basis. The basis of a score is what it rests on: analysis, estimate or judgment. The skill's `decision-memo.md` reference shows the form with an example: "14 analysis, 5 estimate, 6 judgment." In that example, 14 scores come from analysis, 5 from estimates and 6 from judgment.